**My card in Zoom Team Chat won't render. Is stripping it down to almost nothing and rebuilding piece by piece a sensible way to debug it?**

Yes, that is one of two steps recommended by the team-chat troubleshooting guide of the partner-built Zoom plugin, which is kept in Anthropic's knowledge-work-plugins GitHub repository. Under "Card Not Rendering", the guide says: "Simplify to a minimal card and add components incrementally." The other step, listed first, is to validate the card's JSON payload against known-good examples. In practice, you compare your JSON with examples that are known to work, then reduce the card to a minimal version and add its components back gradually.